**`guardrail` across multiple Bedrock upstreams**

The `guardrail` block, which attaches an Amazon Bedrock guardrail to an upstream in the Claude apps gateway, follows an all-or-none rule. Every `bedrock` entry under `upstreams` in `gateway.yaml` has it, or none does. Given a mix, the gateway refuses to start. The reason is failover, in which a request moves on to the next upstream: it could otherwise land on a Bedrock upstream with no guardrail. The block requires Claude Code v2.1.281 or later on the gateway server.